Before restricting Claude's cloud access, a DevOps contractor wants to know what each option would break. In Claude Code's self-hosted Agent Proxy, `SELF_HOSTED_AGENT_PROXY_BLOCK_DANGEROUS_CLOUD_CALLS` lists types of call to block, best effort, for the proxy's cloud identity. Examples of what four of the types cover:

* `secrets`: AWS Secrets Manager, the Systems Manager API, and KMS; Google Secret Manager, Parameter Manager, and Cloud KMS.
* `credentials`: STS and IAM on both clouds, some AWS calls that return another service's token, Google API keys, `setIamPolicy` calls, and services such as Cloud Build and GKE.
* `compute`: EC2 and EBS; Compute Engine calls that write, or that read a VM's serial console output or screenshots.
* `storage`: S3 copies and batch deletes; some Cloud Storage copies.

With any type listed, some indirect calls fail too, such as AWS CloudFormation calls, Google Cloud batch requests, and form bodies sent to Google APIs.